Some pages build their content with scripts in the browser, and a data journalist has found one of these while checking a story. He wants the readable text from that address, and he also wants to look up related coverage without leaving Claude Code.

The Tavily plugin for Claude Code covers both jobs, according to its marketplace listing. It can search the web and return LLM-optimized results, meaning results optimized for use by a large language model. It can also extract clean content from URLs, and the listing states that this includes JavaScript-rendered pages, which is the case he is facing. He can ask Claude in plain words to "extract the content from this URL", or call the skills directly with `/tavily-extract` and `/tavily-search`.